**My worry with AI-drafted memos is citations that merely look right. What wording in the prompt guards against that?**

Two phrases in a Claude Cowork legal research prompt do this work. First, name the source: "via Thomson Reuters" routes the search to authoritative content, available through the CoCounsel Legal (Thomson Reuters) connector, so the citations are verifiable instead of merely plausible. Second, require a citation for every proposition, with a line such as "Cite every proposition to the source you relied on." That instruction forces the memo to show its work, and an unsupported sentence can then be spotted at a glance during review.